A Client ID Metadata Document is the JSON that an authorization server fetches from an MCP client's URL-formatted `client_id`. In SEP-991, the Model Context Protocol (MCP) proposal created 2025-07-07, the authorization server caches the fetched document for future requests and respects HTTP cache headers when doing so. The proposal words caching as a SHOULD and recommends a maximum of 24 hours. Because SEP-991 is a historical record, the current MCP specification is authoritative.